**Q: I inherited a codebase I've never seen. I'd grep for the auth logic but have no idea what anything is called. Do I need to tell Claude Code which files to look at?**

No, Claude Code explores files on its own without being pointed at specific paths. To get oriented, start it in the repository and ask:

```
Give me a 5-bullet summary of what this codebase does and where the entry point is.
```

For the authentication code, describe what you want in plain words:

```
Where is user authentication handled? Show me the file and the key function.
```

When you don't know the exact symbol or filename, asking this way is often faster than `grep`.